Nadia, a language tutor, searches the artifact list in her Claude data export for a vocabulary quiz she made in a chat in the spring of 2026. It isn't there. Neither is a worksheet she deleted a while ago.

Both omissions are by design. The artifact list in a Claude data export excludes deleted artifacts, which accounts for the worksheet. It also excludes legacy artifacts, meaning those made in a chat before September 16, 2026, which accounts for the quiz.

The quiz may still be recoverable. The text of a legacy artifact is usually in the chat where it was made, and the export includes conversation data. Nadia should look in that spring conversation instead of the artifact list.